How can a platform know that retained prompts and responses are landing in its own bucket before end customers depend on the setup? It sends one test request, allows a few minutes, and looks for a new file under `slab/`. Only then should production traffic begin. For Enterprise Frontier Safeguards (EFS, in beta) on Claude Models on Google Cloud (Google managed), the gcloud listing for the US bucket is:

```bash
gcloud storage ls --long --recursive gs://YOUR_BUCKET_US/slab/
```